**Splitting connection details from tool settings**

A logistics startup's dispatch bot lets Claude query a remote shipment server. The team learns that their header, `mcp-client-2025-04-04`, is deprecated and wants to know which parts of the request body to edit.

They are using the MCP connector, a beta Messages API feature for calling tools on remote Model Context Protocol servers. After switching the header to `mcp-client-2025-11-20`, the body needs two edits. First, delete `tool_configuration` from the `mcp_servers` entry, keeping `type: "url"`, `url`, `name` and `authorization_token`. Second, add an `mcp_toolset` object to `tools`, with `mcp_server_name` equal to the server's `name`:

```json
{
  "mcp_servers": [
    {
      "type": "url",
      "url": "https://mcp.example.com/sse",
      "name": "shipments",
      "authorization_token": "YOUR_TOKEN"
    }
  ],
  "tools": [
    {"type": "mcp_toolset", "mcp_server_name": "shipments"}
  ]
}
```

This bare toolset enables every tool. Any restrictions from the old configuration move into the toolset's `default_config` and `configs` fields.